The design-space-explore skill, part of Anthropic's Claude for Manufacturing plugin, generates variants of a CAD model across ranges of parameter values. It instructs Claude to confirm the plan with the engineer before generating any variant. The skill's reasoning is that a live CAD connection "makes 3,000 low-value variants exactly as easily as 30 good ones." A file export has a natural ceiling on how much it yields, and a live connection has none, so asking the engineer first is the only check on the size of a run.